Every Monday, Devon, a product manager, spends an hour hunting through folders for the onboarding design brief, skimming the Q3 budget, and pasting notes into a fresh document for his team.

Claude can do that legwork once the Google Drive connector is turned on in the conversation. Devon can ask it to find the design brief for the onboarding project in his Drive and summarize the decisions that are still open. Next he can have it read the Q3 budget spreadsheet and report which lines are over plan. The question "What files have I worked on in the last week?" gives him his recent work, and a final request can create a file in Drive holding the summary Claude just wrote.

All of this fits in one conversation, because Devon can follow up about a different file or about a detail in the one already discussed.